Last month Olu turned down the sales team's wish for a connector. Budgets changed, so he tries to reverse the decision from his admin script and gets a `400`.

Approve Connector Request in the Claude Admin API rejects a Connector Request whose status is `denied`, returning error code `connector_request_denied`. No member is waiting on a denied request, so enabling the connector would leave the status at `denied`.

Olu has two ways forward. He can enable the connector in claude.ai's settings. Or he can remove any Connector Request Block, which prevents members from asking for the connector, wait until a member asks again, and then repeat `POST /v1/organizations/connector_requests/{directory_connector_id}/approve`.

The endpoint is part of the beta Connectors API for Claude Enterprise organizations; Claude Platform (Claude Console) organizations and those with HIPAA readiness enabled do not have it.